**What does `external_user_details` look like on a Claude API user profile? I'm writing a parser for the update response.**

The object holds details about the entity the profile represents, as the platform states them. In the example 200 response of the Update User Profile endpoint (`POST /v1/user_profiles/{user_profile_id}`), it has seven fields: `account_status`, `country`, `email_hash`, `entity_type`, `name_hash`, `onboarded_at` and `reference_id`.

```json
"external_user_details": {
  "account_status": "active",
  "country": "US",
  "email_hash": null,
  "entity_type": "business",
  "name_hash": null,
  "onboarded_at": "2024-11-02T08:15:00Z",
  "reference_id": "user_12345"
}
```

Your parser should handle `null`, since `email_hash` and `name_hash` are null here. Sending is different: once a value is set it can't be cleared, and `null` is rejected.